**A result can grow as well as shrink**

Late in an eval-based search for a faster Claude API setup, a chosen result may gain a change it didn't have. Changes that never made it into a combination (a set switched on together), and changes the eval has yet to see, each get one trial on top of the result. Where the trial helps, the change stays, and the updated result goes through the check a single further time. These trials happen alongside the result itself and the take-one-away tests, in the removal passes of a measured latency search.